**Snapshots, not diffs, in Claude Tag rule events**

*Settings events give me `updated_fields`, so I figured domain entry events would also be read as a diff. Am I wrong?*

Read them as snapshots. The Activity Feed events `ccr_agent_proxy_rule_created` and `ccr_agent_proxy_rule_updated` describe a Claude Tag domain entry (one kind of proxy rule on a Bundle) as it stands once the change is made. You build the diff yourself by setting the event beside the previous one with the same `rule_id` and comparing fields such as `hosts`, `ports`, `methods` and `action`.

One kind of edit slips past that comparison: a change to the text of a path pattern or path prefix. For the current text, read the domain entry or the credential. The Claude Tag API is a beta for Claude Enterprise organizations only.